On his second week as a heating technician for an InHeat customer in the European Union, a new hire wants to ask Claude about the heating zones and meters in a block he will visit. He has not linked Claude to InHeat yet and wonders whether Claude will know what to do with such questions.

That job falls to the skill named "control", one of three components in the InHeat Control plugin on the Claude marketplace. The skill tells Claude how to answer questions about InHeat projects, buildings, apartments, controllers, heating zones and meters using the InHeat Control connector. It also covers how to connect that connector, which is the technician's first step. The connector reaches ai.inheat.hu, and the plugin is read-only, so he can look things up but cannot change them through it.